**Security handed me an Enterprise Admin API key with `write:members` and nothing more. What kind of Claude Enterprise invites can I really send with it?**

One kind: an invite with `role: "user"` and no groups. `POST /v1/organizations/invites` accepts two roles, `user` and `managed`, and two choices raise the requirement to include the `write:rbac_groups` scope. The first is setting `role` to `managed`. The second is passing a non-empty `rbac_group_ids` list, whichever role you pick. With your current key, this Python call is within scope:

```python
client = anthropic.Anthropic()

invite = client.organization.invites.create(
    email="newhire@example.com",
    role="user",
)
```

For managed members or group assignment, ask for a key that holds both scopes.